# Code review: a `PreToolUse` prompt hook in Claude Code

A developer submitted this hook, which asks a Claude model to screen tool calls before they run:

```json
{
  "hooks": {
    "PreToolUse": [
      {
        "hooks": [
          {
            "type": "prompt",
            "prompt": "Block any Bash command that reads .env files. $ARGUMENTS"
          }
        ]
      }
    ]
  }
}
```

**The wording is fine.** A prompt hook accepts a rule about what to block or allow, as here, or a condition that must hold, such as "All unit tests pass". Agent hooks, which are experimental, accept both styles too.

**The block is harsher than intended.** The developer wanted Claude to try another approach after a denial. As written, an `ok: false` reply from the model denies the tool call, ends the turn, and shows the deny reason in the chat as a warning line. That happens because `continueOnBlock` defaults to `false`. The fix is one field on the handler:

```json
{
  "type": "prompt",
  "prompt": "Block any Bash command that reads .env files. $ARGUMENTS",
  "continueOnBlock": true
}
```

Claude now gets the reason as the tool error and can adjust and continue. This matches what a command hook does with `permissionDecision: "deny"`.

**One assumption needs correcting.** The pull request says approved commands will run without asking. They will not necessarily do so. On `ok: true`, Claude Code treats the call as if no hook were present, and permission prompts still apply.

**The remaining defaults are acceptable.** With `model` omitted, the evaluator is the model Claude Code uses for background functionality. With `timeout` omitted, the limit is 30 seconds.